**Should auto_stop be on when using handle_item()?**

*I've been running self-hosted sandboxes for Claude Managed Agents and figured the poller ought to clean up after itself, so I planned to turn `auto_stop` on in my webhook drain. Any reason not to?*

Yes. Set `auto_stop=False` whenever the poller's claimed items go to `handle_item()`. The `auto_stop` option makes the work poller (`client.beta.environments.work.poller` in the Python SDK) post a stop signal after its iterator exits. But `handle_item()`, the worker method that services one already-claimed work item, force-stops that item on its own, so the stop call already has an owner. The setting is spelled `auto_stop=False` in Python, `autoStop: false` in TypeScript, and `AutoStop: param.NewOpt(false)` in Go's `environments.WorkPollerOptions`.